How much better did a Claude-powered app get after rounds of tuning against a fixed eval? The answer compares two figures recorded during the rounds: the starting version's score on the test cases and the winning version's score on those same cases. Their difference, the test-score delta, is the headline result of the hill-climb. A loop that ran without a train/test split has no separate test figure, so its report gives the whole-set delta and marks that number **directional**.